**What's the Zoho Sprints thing in the Claude marketplace?**

Zoho Sprints is a connector listed in the Claude marketplace on claude.com. Its listing describes the Zoho Sprints MCP Server as letting AI assistants manage agile projects, sprints and work items using natural language, and it names development workflows among the things the connector lets an assistant manage. Natural language here means ordinary written requests: you describe in plain words what you want done with a project or a sprint, and the assistant handles it through the connector. The listing page has an "Add to Claude" link for the connector.